**Q: I grouped a week of Claude usage by model and day in Python and expected chronological output. The dates look shuffled, and some days are missing for some models. Bug?**

That's the default behavior of the Usage and Cost Analytics API (beta). This Python SDK call produces one row per model and day that has usage, with the largest `total_tokens` first:

```python
import anthropic

client = anthropic.Anthropic()

rows = client.beta.organization.analytics.usage.list(
    starting_at="2026-09-01T00:00:00Z",
    ending_at="2026-09-08T00:00:00Z",
    time_bucket_width="1d",
    group_by=["model"],
    limit=10,
)

for row in rows:
    print(f"{row.starting_at} {row.group.model}: {row.usage.total_tokens}")
```

A model that saw no traffic on a given day gets no row, which explains the gaps; a recent day can also be empty because its data hasn't arrived. For a time series, use `order_by=time`, which returns the newest bucket first, and add `order=asc` to start from the oldest.